**`pgrep` shows nothing now. Is the remote machine clear of everything from the Claude Desktop session?**

Not necessarily. On a Linux or macOS machine used for Claude Desktop SSH sessions, `pgrep -fl "$HOME/.claude/remote/"` finds Claude Code and Desktop's `server` helper. Programs that Claude Code left running in the background aren't in that output, so an empty result says nothing about them.

Logged in as the same user, look for them with this command:

```bash
ps -u "$(id -un)" -f
```

Read through the list and end any program that you recognize as started by Claude Code. When you're removing Desktop's programs for that user, do this after ending Claude Code and the helper, and before deleting `~/.claude/remote/`.